The TypeScript, C#, Java and Ruby SDKs limit what a client-side fallback entry can change during streaming. An entry is one item in the model list used by Claude Platform's beta middleware for retrying refusals. In a stream, these four SDKs read just its `model` and `speed` and ignore the rest. Any other value must be set on the request itself, or the request must be sent with streaming turned off.